# Exercise: Put the Size Limits on a Ruby Array Field

This exercise uses structured outputs, a stable Claude API feature that returns JSON matching a schema, through the Anthropic Ruby SDK with Claude Opus 5.6.

**Starting point.** Each list element is described by its own model class, with a required value and an optional explanation:

```ruby
class FamousNumber < Anthropic::BaseModel
  required :value, Float
  optional :reason, String, doc: "why is this number mathematically significant?"
end
```

**Task.** Write a second model, `Output`, whose `numbers` field holds three to five `FamousNumber` objects, then send it in a request. Decide where the limits 3 and 5 belong before you read on.

**Solution.**

```ruby
class Output < Anthropic::BaseModel
  required :numbers, Anthropic::ArrayOf[FamousNumber], min_items: 3, max_items: 5
end

message = client.messages.create(
  model: Anthropic::Model::CLAUDE_OPUS_5_6,
  max_tokens: 1024,
  messages: [{ role: "user", content: "give me some famous numbers" }],
  output_config: { format: Output }
)
```

**Marking guide.**

1. *Nesting.* One `Anthropic::BaseModel` subclass is placed inside another by naming it as the element type. `Anthropic::ArrayOf[FamousNumber]` is the type of the `numbers` field.
2. *Limits.* The tempting mistake is to attach `min_items:` and `max_items:` to `Anthropic::ArrayOf`, since they describe the array. They do not go there. Array-level constraints are keywords of the field declaration, so they follow the type as arguments to `required`. If the field were declared with `optional`, they would be keywords of `optional` in the same way.
3. *Request.* The value of `format` inside `output_config` is the class `Output` itself. Passing that class to `client.messages.create` is how the schema is supplied, so no JSON schema needs to be written by hand here.